# README: federation-config repository

This repository holds our Workload Identity Federation (WIF) setup for Claude Platform as code. A GitHub Actions workflow applies it through the Admin API, whose endpoints under `/v1/organizations` create and manage service accounts, federation issuers and federation rules. Keeping the setup here lets CI provision it and lets us reproduce it in another organization without repeating Claude Console clicks.

## One-time step for each organization

An admin opens `platform.claude.com/keys/workload-identity` in the Claude Console, selects **Connect workload**, and sets the OAuth scope to `org:admin` under **Advanced rule options**. The wizard either makes a new service account with the Admin organization role or asks for an existing admin one. Match the rule to this repository's workflow identity exactly, never to a broad pattern.

## SDK jobs

Jobs that use the Python SDK construct the client with no arguments and receive their settings from the environment:

```bash
export ANTHROPIC_FEDERATION_RULE_ID=fdrl_...
export ANTHROPIC_ORGANIZATION_ID=00000000-0000-0000-0000-000000000000
export ANTHROPIC_SERVICE_ACCOUNT_ID=svac_...
export ANTHROPIC_IDENTITY_TOKEN_FILE=/path/to/jwt
unset ANTHROPIC_API_KEY ANTHROPIC_AUTH_TOKEN
```

`ANTHROPIC_IDENTITY_TOKEN` can replace the file variable, and explicit constructor arguments can replace the whole set. Keep the `unset` line, since either variable outranks federation.

## `ant` CLI jobs

The `ant` CLI understands the same variables, and it also has the flags `--federation-rule`, `--organization-id`, `--service-account-id` and `--identity-token-file`. Use those only in a job that runs a single command. Each command configured that way performs a fresh exchange of the identity token. GitHub Actions tokens include a `jti` claim, and by default Anthropic accepts such a token once, so a second command presenting it is rejected. Jobs with several `ant` commands must use a federation profile, which caches the access token from one command to the next.